Vambe's most significant improvement with Claude was reliable AI-to-AI handoffs, in which one agent passes work to another, according to the Claude Platform case study. Multi-agent reliability rose to over 95%, and the average number of agents per platform went from 1.0 to 2.3. Co-founder Diego Chahuán said: "Claude turned our multi-agent architecture from a technical limitation into our main competitive advantage." The case study gives no specific version for these figures, though it names Sonnet 3.5 and Claude Opus 4.5 elsewhere.